"What do I actually have to fill in?" asks a junior developer at a design agency, who has been handed a half-written Terraform file meant to look up where a Bundle is attached in Slack. The file uses the `anthropic_beta_claude_tag_bundle_target` data source from the Anthropic Terraform provider (`anthropics/anthropic`), and that data source has two required arguments, both Strings.

The first, `bundle_id`, is the Bundle's identifier and starts with `capp_`. The second, `target_id`, identifies the Bundle Target, meaning the attachment of that Bundle to one Slack channel or one Slack workspace, and starts with `btgt_`.

```hcl
data "anthropic_beta_claude_tag_bundle_target" "studio" {
  bundle_id = "capp_..."
  target_id = "btgt_..."
}
```

The prefixes give him a quick check: a `capp_` value belongs in `bundle_id`, and a `btgt_` value belongs in `target_id`.